# Worked example: making a service account a workspace admin and reading the result

An administrator wants a service account to be an admin of one workspace and calls Add Workspace To Service Account, a beta organization method of the Claude API. The route is `POST /v1/organizations/service_accounts/{service_account_id}/workspaces`, with the service account's ID filling the path parameter.

```bash
curl https://api.anthropic.com/v1/organizations/service_accounts/$SERVICE_ACCOUNT_ID/workspaces \
    -H 'Content-Type: application/json' \
    -H 'anthropic-version: 2026-10-21' \
    -H "Authorization: Bearer $ANTHROPIC_API_KEY" \
    -d '{
          "workspace_id": "workspace_id",
          "workspace_role": "workspace_admin"
        }'
```

The bearer token in `$ANTHROPIC_API_KEY` has to be an OAuth access token with the `org:admin` scope; an Admin API key would not be accepted.

A 200 response holds a `BetaServiceAccountWorkspaceMember` object. Its shape, shown with placeholder values, is:

```json
{
  "created_by_actor_id": "created_by_actor_id",
  "implicit": true,
  "service_account_id": "service_account_id",
  "type": "service_account_workspace_member",
  "workspace_id": "workspace_id",
  "workspace_role": "workspace_admin"
}
```

In a real response, `service_account_id` is a tagged ID of the form `svac_...` and `workspace_id` is one of the form `wrkspc_...`. The `type` field reads `"service_account_workspace_member"`, and `workspace_role` is the role the service account has in that workspace.

To see who made the grant, the administrator reads `created_by_actor_id`. It holds the tagged ID of the actor who created the membership, in the form `user_...` or `svac_...`, and it may also be null.

The values above only illustrate the fields. In practice `implicit` is true for the implicit default-workspace membership, whose role is `workspace_user`.